Artificial Lawyer and LawSites are the two legal tech RSS feeds in the reg-feed-watcher source catalog, a reference file in the regulatory-legal plugin of Anthropic's claude-for-legal repository. Artificial Lawyer (`https://www.artificiallawyer.com/feed/`) covers legal tech and AI regulation news. LawSites, Bob Ambrogi's site (`https://www.lawsitesblog.com/feed`), covers legal tech and also the regulation of legal AI. Neither requires authentication, and both are classed as secondary sources, whose content is to be treated as leads and not as authority.